Two colleagues at a travel booking startup have different needs. One wants Claude to hand back itinerary data in a set format, and the other wants Claude's calls to their booking tool to fit what the tool expects. They are unsure whether one feature serves both.

Structured outputs on the Claude Developer Platform can be used in two ways, with JSON or with tools. For JSON, the developer provides the schema definition, a description of the required data structure, in the API request. That route suits the itinerary data. For tools, the developer defines the tool specifications, and Anthropic says Claude's output conforms to those tool definitions automatically. That route suits the booking calls. As of Anthropic's February 4, 2026 update, the feature was generally available for Claude Sonnet 4.5, Opus 4.5 and Haiku 4.5.